**Comparison: what Claude does and what people do in PCV's worker research**

Pacific Community Ventures (PCV), a community lender, runs its voice survey tool AIKKA on Claude Opus through the API. Anthropic's case study on PCV shows how the work is split between the model and the staff. "Tagging" or "coding" means labeling each transcribed response by sentiment, emotion and theme.

| Task | Who handles it |
|---|---|
| Tagging responses | Claude does the tagging. |
| Checking the tags, early on | The data scientist reviewed nearly everything by hand. |
| Checking the tags, later | The team runs spot checks. |
| Judging the insights | PCV's team monitors, evaluates and assesses them. |
| Explaining the findings outside PCV | PCV's team communicates them to external stakeholders. |
| Acting on worker feedback | Small business owners receive it with names removed. |

The checking step is the one that changed. Over the year before the case study, the team's confidence in Claude's tagging rose to the point where spot checks could replace the earlier line of manual review, and staff were freed for the analysis itself.

Bulbul Gupta, PCV's CEO and President, described both the gain and its limit. "Claude has brought the analysis time down massively," she said. "It's still on our team to monitor, evaluate, and assess the insights, and communicate the 'so what' to external stakeholders."

The last row of the table concerns the owners PCV serves. Most are small businesses that lack the HR teams bigger firms use to listen to employees. PCV assembles the survey responses, without names, into feedback loops on retention and satisfaction so that these owners have something to act on.